A support operations lead connected the company's order API to Claude Tag two weeks ago. Now he wants Claude limited to certain kinds of request on the order lookup paths, and he is thinking about deleting the connection and starting over.

The existing custom connector (Claude Tag's link to an HTTP API outside its connector list) can be tightened in place. After saving, where the credential has an allow rule, an admin can narrow it by HTTP method and by path:

1. Open the connector's page.
2. Open the credential's row menu and select **Edit**.
3. In the **Edit connection** dialog, narrow the credential by HTTP method and path.

This option depends on the credential having an allow rule.